**Coverage check: cURL versus the SDK languages in the claude-api skill**

*Comparing options for a spike. If I stay with plain cURL, what does the skill lack compared with Java?*

One item: the tool runner. In the `claude-api` skill, Claude's reference pack for building on the Claude API, the tool runner is a beta feature covered for Python, TypeScript, C#, Go, Java, PHP and Ruby, and it is marked not applicable for cURL. The two main surfaces are the same either way. The Messages API is covered for all eight languages, and so is Claude Managed Agents, the Anthropic-hosted agent surface that is in beta. A cURL spike can therefore exercise both surfaces, while Java adds the beta tool runner material.